Jackie Vullinghs, Partner at the venture capital firm Airtree, built a personal CRM with Claude Code. The CRM is connected to Claude Cowork through a custom MCP, which lets others on the Airtree team query it. Vullinghs offered it as an example when explaining Airtree's finding that Cowork's value grows with the number of systems connected to it.